**If I put `Bash(rm *)` in `--disallowedTools`, does Claude lose Bash entirely?**

No. In Claude Code, a scoped rule such as `Bash(rm *)` leaves the tool available and denies only calls that match as written. A bare tool name behaves differently and removes the matching tools from Claude's context: `"Edit"` removes Edit, `"mcp__*"` removes every MCP tool, and `"*"` removes every tool. The exception is `EndConversation`, which stays while any other tool remains.

```bash
claude --disallowedTools "Bash(rm *)" "Edit"
```

That command keeps Bash, denies matching `rm` calls, and removes Edit. The flag, also spelled `--disallowed-tools`, sets deny rules for a session that runs on the machine where you start it.